**When a tool call comes back normally, what should the block I send to Claude look like? Do I hardcode `is_error` to false?**

Don't hardcode it. A Model Context Protocol (MCP) tool result has its own optional `is_error` flag, so a call can complete and still report an error. The Rust client in the "Build an MCP client" tutorial (docs version 2026-07-28) passes that flag along and uses `false` only when the result doesn't set it:

```rust
tool_results.push(json!({
    "type": "tool_result",
    "tool_use_id": id,
    "content": payload,
    "is_error": tool_result.is_error.unwrap_or(false),
}));
```

`id` is the ID from Claude's `tool_use` block that requested the tool. `payload` is the result's text blocks joined by newlines, or the serialized `structured_content` when there is no text.